Termination of Anthropic's example Python async tool loop for the Claude Messages API happens after three kinds of response. A running call here means a slow tool call answered with `status: "running"` and not yet finished.

- Claude ends its turn and no call is running.
- Claude ends its turn with a call running, and none finishes within 30 minutes.
- The response stops for another reason, such as `max_tokens`. The loop leaves that response out of `messages`.

If a running call does finish inside the 30 minutes, the loop sends the late results and carries on.